**What an eval is, and how Claude Academy's "Introduction to Evals" teaches it**

An eval, as the Claude Academy course "Introduction to Evals" defines it, is a test run on your own cases that yields a number you can decide from. The reason to build one is that published model comparisons were produced without your prompt. None of them has seen it, so a test on your own cases supplies evidence that those comparisons lack.

The course teaches this through one recurring example company. Meridian is a fictional engineering consultancy, and each of the four main lessons follows the same pattern: a short video comes first, and then the lesson shows how Meridian built and ran an eval for one prompt.

Three of those four lessons add an exercise in close reading. You look through Meridian's code, prompt, or workflow file and locate the line that performs each job. No script is offered for download, so you study Meridian's material inside the lessons. Afterwards you build an eval of your own in the same way Meridian did.

Two abilities are the intended result. The first applies at decision time, when you choose a model and a prompt from evidence. The second applies once the prompt is live, because the course also aims to leave you able to keep checking after launch.